Developers who want to find an agent skill, install it and keep a local copy inside their own codebase can use a registry built on Anthropic's open Skills spec. That registry is skills.sh. Its creator is Andrew Qu, who serves as Chief of Software at Vercel, a company whose platform is used for building and deploying web applications and agents.